**What sort of vendor does Anthropic want on the Claude Marketplace?**

Anthropic says it is looking for companies that build Claude-powered products designed for the needs of enterprise customers in three areas: security, scale, and compliance. That description has two parts. The product runs on Claude, and it is built with enterprise buyers' requirements in mind. This matches the audience of the Claude Marketplace, which features Claude-powered tools for enterprise customers and lets organizations buy them with some of their existing Anthropic commitment. A company that thinks its product fits can apply through the partner waitlist, and Anthropic's team then discusses eligibility with it.